**Where an initiation report lists its references**

Every URL cited in a report assembled by Anthropic's initiating-coverage skill has to be a clickable hyperlink, and every reference is listed with its date. Five categories organize the list: SEC filings (linked to EDGAR), earnings calls (linked to transcripts), company materials, industry reports and news articles. Alongside it go the detailed assumptions of the financial model and extra tables for extended projections, comparable companies detail and sensitivity analyses. The skill's Task 5 reference, found in the anthropics/financial-services repository, assigns all of this to pages 41-50, the Appendices.